A developer who hits a problem with Anthropic's agentic coding tool can report it in either of two ways. One is to open an issue on GitHub in the anthropics/claude-code repository. The other does not require leaving the tool: inside Claude Code, the user types the `/bug` command to send the report directly.